**After `new_tab` succeeds I return a friendly "Opened a tab" text next to the state block. Clicks accept that shape, so why does this one fail?**

Tab-management results are stricter. In the browser use tool (`browser_toolset_20260801`), the Claude API itself renders the results of `new_tab`, `switch_tab`, `close_tab` and `list_tabs` from the `browser_state` block, the structured report of open tabs. On success, `content` must be exactly that one block. Adding your text causes `invalid_request_error`. A `new_tab` result must additionally have exactly one `tab_opened` entry, and it has to match the active tab. Here is valid `content` for `new_tab`:

```json
[
  {
    "type": "browser_state",
    "tabs": [
      { "tab_id": "tab-1", "title": "Documentation", "url": "https://example.com/docs" },
      { "tab_id": "tab-2", "title": "Pricing", "url": "https://example.com/pricing", "active": true }
    ],
    "state_changes": [{ "type": "tab_opened", "tab_id": "tab-2" }]
  }
]
```